**What Git commands get my plugin onto GitHub in the right layout?**

*I rarely use Git. I made an empty repo on github.com for a plugin that I want in Anthropic's directory. What now, and from which folder?*

Run the commands from inside the plugin folder itself. This example uses a plugin named `expense-reports` and a repository named `example-corp/expense-reports`, so swap in your own repository name and commit message:

```bash
git init -b main
git add .
git commit -m "Add the expense-reports plugin"
git remote add origin https://github.com/example-corp/expense-reports.git
git push -u origin main
```

Afterward, the repository's page on github.com shows `.claude-plugin/`, `skills/`, and the other plugin files at the repository root. Remove `.DS_Store`, `Thumbs.db`, `desktop.ini`, and `__MACOSX` entries first, because validation blocks a plugin that contains them.